`anthropic_beta_agent`, the Anthropic Terraform provider's data source for a Claude Managed Agents agent, exposes fourteen read-only attributes: `archived_at`, `created_at`, `description`, `execution_identity`, `id`, `mcp_servers`, `metadata`, `model`, `multiagent`, `name`, `skills`, `system`, `tools` and `updated_at`. The `metadata` attribute is a Map of String. Three attributes are attribute lists, namely `mcp_servers`, `skills` and `tools`.

```hcl
output "agent_name" {
  value = data.anthropic_beta_agent.example.name
}
```